# Administrator note: enabling computer-to-computer moves in Claude for Government

Members using Claude Desktop with Claude for Government can export their data to a zip file and import it elsewhere only when their organization allows it.

## The main switch

A tenant administrator or organization owner opens the admin portal, goes to **Settings > Config > Product availability**, and turns on **Export and import between computers**. (A tenant is an agency's Claude for Government deployment.) Other deployments set `claudeAiImport` keys; in Claude for Government this switch is used in their place.

## Switches for specific data types

Four kinds of data need a second switch turned on in addition to the main one.

| Data to move | Switch that must also be on |
| - | - |
| Skills | **Let members create skills** |
| Scheduled tasks | **Scheduled tasks** |
| Plugins | **Let members add their own plugins** |
| Local MCP servers | **Let members add their own connectors** |

## What members will ask

A member whose **Import & export** page in Claude Desktop has no **Export** button should update Claude Desktop first and then contact an administrator. The move needs version 6.6395.0 or later on both computers. When such a request arrives from someone with a current app, check the main switch.

## If the organization does not allow the move

Members then depend on an IT administrator to copy their Claude Desktop data. Timing is important, because the copy replaces whatever Claude Desktop data exists on the new computer. It should happen before the member starts using Claude there.